New regulations keep arriving, and each one has to be read against the same products. A Claude Cowork user can keep three things in place for the next rule: product context, instructions and memory. The way to do so is to take the working folder used for the regulatory analysis and save it as a project in the Claude desktop app.